To get last week's Claude numbers into a data warehouse, a developer at a bike-sharing company considered driving a headless browser through the Claude Console and scraping the charts.

Scraping is unnecessary. The Usage and Cost API gives code granular access to an organization's historical API usage and cost data. The data is similar to what the Console displays on its Usage page (`platform.claude.com/spending/api-usage`) and Cost page (`platform.claude.com/spending/cost`). This cURL request, sent with an Admin API key, fetches seven days of usage in daily buckets:

```bash
curl "https://api.anthropic.com/v1/organizations/usage_report/messages?\
starting_at=2025-01-08T00:00:00Z&\
ending_at=2025-01-15T00:00:00Z&\
bucket_width=1d" \
  -H "anthropic-version: 2026-10-21" \
  -H "x-api-key: $ANTHROPIC_ADMIN_KEY"
```

Cost reports come from `/v1/organizations/cost_report`. The API is legacy and supported for Claude Console organizations. For a new integration, the Usage and Cost Analytics API (beta) is the recommended choice.